**I want our biggest spenders for the whole month at the top. The Claude Enterprise `cost_report` hands me day after day instead. Is the newer API shaped differently?**

Very much so. The legacy `usage_report` and `cost_report` are organized by time bucket: oldest first, empty buckets included, each bucket holding at most its top 100 groups, and `limit` counting buckets.

The Usage and Cost Analytics API (beta; `/v1/organizations/analytics/usage` and `/v1/organizations/analytics/cost`) returns flat rows, one for every combination that has data, so smaller groups aren't cut off at 100. `limit` counts those rows. The `order_by` parameter ranks them by a metric you choose across the whole range, which gives you the top-spender list. If you later want a timeline, the rows can be ordered by time bucket instead.